A staff engineer, tired of warnings too vague to act on, wants to see what a usable write-up looks like. The `report-spec.md` of the Claude Security plugin for Claude Code sets its bar with a made-up SQL injection case. It rejects this: "The code may be vulnerable to SQL injection. Consider using parameterized queries as a best practice."

The accepted version states the impact: any unauthenticated caller can read every row of the `users` table, including password hashes and email addresses. It gives the location as `api/app.py:3` in `get_user`, CWE-89. It traces `name` from the query string in `handlers.py:41` into the SQL string, noting that `validate_name` in `handlers.py:38` checks length only. It ends with a specific input:

```
GET /users?name=' OR '1'='1
```

This input makes the WHERE clause tautological (always true) and returns the full table.